Four channels define what an attacker could get Claude to leak from a conversation: the individual user's prompt, their project, their artifacts and the connections they have activated. Data that Claude cannot access in the conversation through one of these is outside the reach of such a trick. This scope describes the data-leak risk of Claude's code execution and file creation feature, in which Claude runs code in a sandbox and may be misled by malicious instructions placed in external files or websites.